`check_analysis_sql` screens queries for the analysis delegate of the merchant agent in anthropics/commerce-agents. Before the backend runs a query, it refuses anything other than one SELECT without comments. The read-only role and merchant scoping are owned by the backend. Separate limits apply to each query and to the whole run:

```
Each query:  analysis_query_timeout_s
             cap_analysis_table (max_analysis_rows, max_analysis_table_chars)
The run:     analysis_timeout_s
             max_analysis_iterations
             max_delegate_calls_per_turn
```